Product teams, engineering teams and go-to-market teams that keep their information in Dragonboat, or in tools synced into it, can reach that information from Claude. The listing that offers this describes the data and insight as live. The plugin that provides the access is named Dragonboat, and it appears in the Claude marketplace with those three groups as its stated audience.